An amateur astronomy club has a Java bot that fetches long observing logs for Claude. A volunteer knows the logs should be marked for caching, yet keeps losing track of which builder nests inside which.

With the tool runner in the Claude Java SDK (beta), a runnable tool returns a cached result through nested calls, best read from the inside out. `BetaCacheControlEphemeral` is the prompt caching marker. `BetaTextBlockParam` carries the text together with that marker. `Content.Block.ofText` wraps the text block, and `Content.ofBlocks` takes a list of such blocks.

```java
BetaRunnableTool searchDocuments = BetaRunnableTool.of(SearchDocuments.class, input -> {
    String largeResult = "..."; // the observing log
    return BetaToolResultBlockParam.Content.ofBlocks(List.of(
        BetaToolResultBlockParam.Content.Block.ofText(
            BetaTextBlockParam.builder()
                .text(largeResult)
                .cacheControl(BetaCacheControlEphemeral.builder().build())
                .build())));
});
```

`SearchDocuments` is the tool's annotated input class. The marker sits on the inner block because the runner cannot currently place it on the outer `tool_result`.